The Agent SDK monthly credit, which pays for Claude Agent SDK usage on Claude plans starting June 15, 2026, is per-user. It belongs to an individual account. On Team and Enterprise plans, every eligible user claims their own credit. The amounts can't be pooled, transferred, or shared, whether between teammates or across the organization as a whole.